**The API's header tells me what broke my thinking blocks. What extra does `prefix_diff.py` give me?**

It gives you the location of the change and leads into your code. For a preserved-thinking prefix break, where the conversation before a replayed `thinking` block has changed, the Claude API's diagnosis header and the script use the same `pattern` word, accompanied by a `kind`. An example is `system_rerendered` with `system_changed`. No translation between the two is needed.

The script adds an attribution line saying what changed, such as `system[i] changed at char N` or `tools: X added`. Its `--scan` option reports leads to the code likely responsible, for instance time and environment reads near prompt builders. Those leads are heuristic, so verify each one before changing code.